Picture a memory file of style rules under `/mnt/memory/` that an agent overwrites with a `bash` command during a self-hosted Claude Managed Agents session. The edit never uploads to the hosted store, yet subsequent tool calls in that session see the rewritten rules until the store next changes that memory. Preventing the local edit takes a read-only mount of the path or turning `bash` off. This is how a `read_only` memory store behaves when the Python, TypeScript or Go SDK worker downloads it: upload is blocked and local modification is not.